**Q: Our Claude Tag Bundle credential should go only to URLs under `/api/v1/` and `/api/v2/` on the host, not everywhere. Which setting does that, and how would I remove the limit later?**

Use `path_prefixes` in the Claude API's beta Update Bundle Credential request. It lists the starts of the paths that Claude Tag sends the credential to, and it is the whole list, not an addition to the current one. You can give up to 8 entries of up to 128 bytes each, and every entry must start with `/`.

```json
"path_prefixes": ["/api/v1/", "/api/v2/"]
```

To lift the restriction, send null or an empty list, which allows every path. An update that lets the credential match requests it did not match before must include the secret.